Testing a new skill in Claude starts with a new chat. A skill is a folder of written instructions, and the fresh chat ensures that Claude can't see the conversation where it was made, so only the skill carries over. If memory is on, turn it off for that chat only, and do so before sending the first message. Then send a request that should trigger the skill. For a skill about dog descriptions, that request is "Describe a dog."